Placeholders like `{{requester_name}}`, `{{response_deadline}}` and `{{matter_reference}}` mark the parts of a legal response template that differ each time: names, dates and specifics. Legal requirements and standard language, by contrast, stay fixed from one use to the next. Drawing that line and choosing clear double-brace variable names is what the Template Creation Guide asks for in the legal-response skill (`/legal-response`), which Anthropic includes in its Legal Productivity Plugin.